Logs from Kenji's Model Context Protocol (MCP) client show failed calls with error code `-32021`. His handler prints "request failed" and nothing more, so he cannot tell what the server wanted.

In SEP-2575 ("Make MCP Stateless"), a Final proposal created 2025-06-18, that code marks a `MissingRequiredClientCapabilityError`: the request needed a capability that the client did not declare. Its `error` field has this shape:

```ts
export const MISSING_REQUIRED_CLIENT_CAPABILITY = -32021;

error: Error & {
  code: typeof MISSING_REQUIRED_CLIENT_CAPABILITY;
  data: {
    requiredCapabilities: ClientCapabilities;
  };
};
```

Kenji should read `error.data.requiredCapabilities`, a `ClientCapabilities` value listing what the server requires from the client to process the request. He can log it and compare it with the `clientCapabilities` he sent. Over HTTP the error comes with status `400 Bad Request`.

SEP-2575 describes the design as accepted; the current MCP specification is the authority on today's requirements.